After adding a backup model to a home-brewing advice app, its solo developer wants proof that the backup is catching what `claude-sonnet-5-6` declines. The only alert so far watches the error rate, and it has never fired.

It can't fire for this. A classifier refusal on the Claude API is an HTTP 200 response with `stop_reason` set to `refusal`, so error rates don't include it. The recommended monitoring uses two separate logs. One records each refusal. The other records each response that a fallback model served, meaning the second model that received the same request. The alert goes on the gap between the two counts.

If a day shows 40 refusals and 31 fallback-served responses, the difference of nine is the number to investigate, because those refusals have no matching fallback response.